**Telling the loop what "better" means**

"Maximize the eval score" is the only goal written into the tuning plan for a Claude-based grant-proposal assistant, although the nonprofit behind it mainly wants a smaller bill at the same quality.

An optimizer in an eval hillclimb, a loop that repeatedly edits and re-scores the app, optimizes exactly what is registered. In one measured search, a quality-only climb raised cost per deliverable by 75%. When the goal is cost subject to quality, three adoption gates are the objective and belong in the plan sign-off:

1. **Quality band:** the held-out score stays within a band of the incumbent, named before running.
2. **Cost margin:** the candidate is strictly cheaper beyond a registered margin, at the stated pricing basis.
3. **Mechanism:** the predicted cause, such as fewer tool calls, appears in the measurements.

A change is adopted only if all three pass.